**I've clicked through what feels like every page of Zoom Marketplace and still can't find the subscription ID for my WebSocket setup. Where is it hiding?**

It isn't in the Marketplace UI at all. The websockets skill in the partner-built Zoom plugin for Claude (GitHub repository anthropics/knowledge-work-plugins) explains that the value for `ZOOM_SUBSCRIPTION_ID` is returned in the subscription create API response. Your app calls the subscription API and then stores the identifier itself. For that reason the skill lists the key as needed after setup. Once saved, `ZOOM_SUBSCRIPTION_ID` is the persisted subscription identifier used to reconnect or resume the Zoom WebSocket subscription.